**What situations do Anthropic's sample attestation rules for Security posture cover?**

*Short list, please. I'm scoping a sprint.*

There are five sample rules for your security information and event management (SIEM) system, each reading activities from the Compliance API Activity Feed:

1. Someone accepted the risk of not meeting a control.
2. Someone attested to a control as Failed.
3. An unexpected editor, meaning someone outside your allowlist, changed an attestation.
4. One person made a burst of attestation changes.
5. An attestation ended automatically.

All five read the same activity type, so every query opens with this line:

```sql
type == "org_security_control_attestation_updated"
```

The rules differ in what follows it: conditions on fields such as `status`, `action` and `actor.type`, and, for the burst rule, a grouped count.